**When the project memory file turns into a manual**

Tomás runs data migrations for a logistics company. He keeps a twelve-step checklist in a notes app and pastes it into Claude Code before every migration. A teammate tried moving it into CLAUDE.md, the project's instruction file, and that section has since grown into pages of procedure.

Both symptoms point to a Claude Code skill, a `SKILL.md` file of instructions. A skill fits when you keep pasting the same instructions, checklist or multi-step procedure into chat, or when part of CLAUDE.md has become a procedure rather than a fact.

The loading behavior is the reason. Unlike CLAUDE.md content, a skill's body loads only when the skill is used, so Tomás's long checklist costs almost nothing until a migration actually calls for it.